To let Claude see and control a desktop through the Messages API, add one object to the request's `tools` array. No beta header has to accompany the call when this toolset version is used. The object that enables the computer use tool is `{"type": "computer_toolset_20260801"}`, and that single declaration exposes member tools such as `screenshot`, `left_click` and `type`.